Read-only git commands lost part of their automatic approval in version 0.3.325 of the Claude Agent SDK for TypeScript. The deciding factor became the repository that the command runs in. If it is not the working directory's repository, an additional directory's repository or a trusted one, the command goes through the permission flow instead of being auto-approved, even though it only reads.